A one-to-one direct message with Claude Tag, Anthropic's hosted Slack app, runs on the user's own claude.ai account. The session works with the connectors the user added to that account, in place of the connections an admin configured for a channel. Because of this, a DM is the closest match to a Claude Code session running on the user's own credentials.